**How long should I hold a wait call before answering?**

Anthropic's async tool loop tutorial for the Claude Messages API computes the limit per response. Holding means leaving Claude's `wait` call unanswered while background work runs. The ceiling is the `max_wait_seconds` value that you declared on the wait tool, 600 in the example. Any integer `timeout_seconds` in the wait calls' input can lower it, and the smallest value wins. If the response includes any tool other than `wait`, the limit stays 0.

In this Python code, `calls` holds the response's `tool_use` blocks:

```python
MAX_WAIT_SECONDS = 600
# Last entry in tools:
# {"type": "wait_20261101", "name": "wait", "max_wait_seconds": MAX_WAIT_SECONDS}

limit = 0
if all(call.name == "wait" for call in calls):
    limit = MAX_WAIT_SECONDS
    for call in calls:
        timeout = call.input.get("timeout_seconds")
        if isinstance(timeout, int):
            limit = min(limit, timeout)
```